Whether Claude sees a note left in CLAUDE.md can depend on how the file reaches it. Under Claude Code 2.1.72 (March 10, 2026), certain text was left out when CLAUDE.md was injected automatically, yet the same text still showed when the file was read with the Read tool. The text treated this way was anything inside an HTML comment, written `<!-- ... -->`.